Host, path prefix, key, and version are the four pieces of a key-authenticated compliance call. For an organization with a Compliance Access Key or an Admin API key, the host is `https://api.anthropic.com`, the prefix is `/v1/compliance/`, the key goes in `x-api-key`, and the version goes in `anthropic-version` each time. Put together, they form a Compliance API request such as this cURL read of the Activity Feed, which needs the `read:compliance_activities` scope:

```bash
curl --fail-with-body -sS \
  "https://api.anthropic.com/v1/compliance/activities?limit=1" \
  -H "x-api-key: $ANTHROPIC_COMPLIANCE_ACCESS_KEY" \
  -H "anthropic-version: 2026-10-21"
```